**Covering every event in a Bedrock session**

A Managed Agents session on Amazon Bedrock has many kinds of events, each labeled by a `type` string such as `user.message`, `user.interrupt` or `user.tool_confirmation`. In the beta API, those strings are values of `BetaManagedAgentsBedrockSessionEventType`. The events themselves, across every kind a session can have, form the union `BetaManagedAgentsBedrockSessionEvent`.

```
BetaManagedAgentsBedrockSessionEvent =
  BetaManagedAgentsBedrockUserMessageEvent
  or BetaManagedAgentsBedrockUserInterruptEvent
  or BetaManagedAgentsBedrockUserToolConfirmationEvent
  or 34 more
```